**Pilot `usage` as the basis of a Claude eval cost estimate**

The `usage` field on an eval's result rows records the tokens that each case consumed. For a Claude app's eval, the `usage` from the pilot (the initial trial run) is the only data from which a cost estimate should be derived. Historical-log surveys and dataset medians are routinely 2-4× off. They don't reflect the mode flags, cache state, agentic turn count or retries that the eval actually runs.